**Which breakdown of Claude usage data shows what could move to batch?**

No single breakdown does, and a profile grouped only by model hides the split completely. Segment the data first:

1. Group by `service_tier`. This shows what already runs as batch.
2. Use a finer `time_bucket_width`. Scheduled jobs show up as spikes that coarse buckets blur.
3. Ask the application's owner which of the remaining traffic can wait.

The third step cannot be skipped, since a spike suggests a scheduled job without proving that nobody needs its output quickly. Once the split is known, the Claude API batch savings ceiling, the most that batching could save, is 50% of the spend on standard-tier traffic that no one is waiting on.